**Q: We run self-hosted Claude Managed Agents on Compose in staging and Kubernetes in production. How does the shutdown before a database restore differ between the two?**

Some of it is shared. In both environments, stop your own workers and the applications that call the server. If a tool such as Argo CD manages the deployment, switch off its automated sync, since it can undo your changes and restart whatever you stopped. Sync stays off until everything runs again and the tool's source matches what you deployed.

The difference is in what starts sandboxes. On Docker Compose, stop the `sandbox` service. On Kubernetes, scale every `cma-dispatcher` Deployment to 0. That leaves existing pods running, so stop each sandbox that you suspect individually.